# validate_regex

`validate_regex` is a Python helper that scores regular expression output in code-based grading, an evaluation technique that checks the syntax of code generated through the Claude API. It strips the output and compiles it with `re.compile`. If the pattern compiles, the function returns 10, the perfect score. If compilation raises `re.error`, the syntax is invalid and the function returns 0.

```python
import re

def validate_regex(text):
    try:
        re.compile(text.strip())
        return 10
    except re.error:
        return 0
```